Context retrieval and the handling of items and documents account for ten of the tool names published for Tana, a meeting and knowledge product in the Claude marketplace. Retrieval is named in `contextRetrieval`. Items are the subject of `getItemInfo`, `createItems`, `deleteItems` and `pinItem`. Documents figure in `moveDocuments` and `generateImageDocuments`. The remaining three refer to edges, tables and artifacts: `listEdges`, `manipulateTable` and `createArtifact`. Each appears under the Tools heading of Tana's page on claude.com.